A backend developer at an insurance company signs in to Claude Code through his employer's Enterprise Admin Console sign-in. He would like to dictate prompts aloud, and he has pointed Claude Code at a different API address himself. The spoken input is still unavailable, and so are two other features he went looking for.

This is expected as of Claude Code 2.1.359, released January 5, 2027. That version changed three features to be off under an Enterprise Admin Console sign-in: cloud sessions, voice mode and claude.ai connectors. They stay off even when the user sets `ANTHROPIC_BASE_URL` personally.

His own value for `ANTHROPIC_BASE_URL` is therefore not a way to switch any of the three on, and editing it further will not help. The deciding factor is the kind of sign-in: while it is an Enterprise Admin Console sign-in, all three remain off.